A warehouse robotics company has an internal identity service that always labels its tokens in one fixed pattern, covering the project and the environment. The developer wants production jobs to get Claude API access based on that label.

In Workload Identity Federation, that label is the token's subject, and a federation rule can match it with `subject_prefix`. The field suits issuers that write the subject in the same format every time. The prefix should name the company's organization or project, plus the branch or environment.

Despite the name, the value acts as a prefix only when it ends in `*`. With no trailing `*`, `subject_prefix` has to equal the entire subject, so a partial string won't match.

GitHub Actions writes the subject in more than one format. A rule for it, such as an `anthropic_federation_rule` in the Anthropic Terraform provider, can match `claims` like `repository_id` instead.